**`active_day_count` for Claude Tag: sometimes null, sometimes 0. Same thing?**

They differ. In the List User Activity response (`GET /v1/organizations/analytics/users`, Claude Enterprise, `read:analytics` scope), `claude_tag_metrics.active_day_count` tracks days a user with a linked Claude account was active in Claude Tag in Slack. It is null whenever Claude Tag data cannot be read for the request. If the data is readable, a row filtered by project (a `project_id` value in `filter[]`) shows 0, and any other row shows null when none of the covered days was measured. So null means the data was unreadable or unmeasured. A 0 means no activity on the measured days, except on project-filtered rows, where 0 comes from the filter.